During code review on a campground's rules chatbot, two lines draw questions. One branch handles a reference that points at nothing, and an assertion insists that each reference covers exactly one rule.

Both lines misjudge how search result citations work in the Claude Messages API. The rules are sent as text blocks inside a `search_result`, and a `search_result_location` citation marks a range of them. Its `end_block_index` is always greater than its `start_block_index`, so the range is never empty and the first branch will never run. The assertion is wrong in the other direction, because one citation may span several consecutive blocks.

If the quiet-hours and generator rules are the second and third blocks, a citation of both contains:

```json
{"start_block_index": 1, "end_block_index": 3}
```

The end index is exclusive, and `cited_text` then holds the full text of both rules, concatenated.